Build engineer Kofi has a service account in his Anthropic organization for the nightly test pipeline. A new project workspace has just been created, and his Go provisioning code needs to attach that account to it and then show which such accounts the workspace holds.

The Anthropic Go SDK has a beta sub-service for this, `client.Beta.Organization.Workspaces.ServiceAccounts`, separate from `Workspaces.Members`. `Add` sends POST /v1/organizations/workspaces/{workspace_id}/service_accounts and returns `*anthropic.BetaServiceAccountWorkspaceMember`. `List` sends GET to that path and returns `*pagination.PageCursor[anthropic.BetaServiceAccountWorkspaceMember]`. For both, the string argument is the workspace ID.

```go
// addParams is an anthropic.BetaOrganizationWorkspaceServiceAccountAddParams
added, err := client.Beta.Organization.Workspaces.ServiceAccounts.Add(ctx, workspaceID, addParams)

// listParams is an anthropic.BetaOrganizationWorkspaceServiceAccountListParams
page, err := client.Beta.Organization.Workspaces.ServiceAccounts.List(ctx, workspaceID, listParams)
```